Product manager Elise has years of design advice jumbled in one long document and wants a sensible way to split it up for Claude. Claude Academy's design example for Claude Skills (reusable packages of instructions) offers a layout. There, Claude creates design-elevation/SKILL.md, defining when and how the skill activates, plus five reference files:

- DESIGN_INTERROGATION.md holds five levels of questions to run before delivering.
- TECHNIQUE_CATALOG.md lists 400+ visual techniques organized by what they achieve.
- REFERENCE_LIBRARY.md collects exemplars such as Stripe, Linear, Airbnb, Bauhaus and Swiss Design.
- ELEVATION_PROTOCOL.md sets out an 8-phase refinement process, from foundation assessment to uniqueness confirmation.
- DESIGN_PHILOSOPHY.md covers balancing expertise with restraint.

Elise can ask Claude for a Skill with these same references once code execution and file creation is on in Settings > Capabilities > Skills.